**Tracing one URL through the checks on a Managed Agents `web_fetch` call**

Suppose an agent built on Claude Managed Agents asks to read `https://docs.example.com/guide`. Three separate lists can decide whether the page arrives.

**The tool's own list.** The `web_fetch` entry in the `configs` array of `agent_toolset_20260401` may hold `allowed_domains`, meaning only these hosts, or `blocked_domains`, meaning never these hosts. One entry can hold one of the two, never both. This list works in any environment type. If it rules out `docs.example.com`, the agent receives an `agent.tool_result` event with `is_error: true`, and the content names `url_not_allowed`.

**The organization's list.** When the organization has set domain restrictions, they apply together with the tool's list. The fetch returns an error result if either list excludes the URL. Redirects count too: should the guide redirect to a host that either list excludes, the call returns an error result although the requested URL was acceptable.

**The environment's list.** If the environment uses `limited` networking, its `allowed_hosts` must match the URL's host, or the fetch comes back as an error result. Adding `docs.example.com` there removes that obstacle, with a side effect: the host becomes reachable from the sandbox as well.

Now imagine the same host appearing as a `web_search` hit. The three lists still apply, but the outcome looks different. A result outside the search tool's own list is silently left out. Only results allowed by both the organization's list and the tool's list are returned, and under `limited` networking, results from hosts that `allowed_hosts` does not match are omitted.